`mcp.private_hostnames` in the self-hosted Claude Managed Agents settings file is where a new private host gets a second listing, provided you control its DNS records. Enter the name there with the port omitted. Its companion, `mcp.allowed_hostnames`, follows the opposite rule: an entry lacking a port allows all ports, so spell out each port in use, as in `login.example.com:443`. Check both when setting up workload authorization grants (beta, per-agent OAuth tokens).